**What comes back after adding a file to a session**

After a file is successfully attached to a Managed Agents session, the Claude API answers with status 200 and a JSON record of the resource. In the example response, that record has its own `id` (`sesrsc_011CZkZBJq5dWxk9fVLNcPht`), which differs from the `file_id` of the upload. It also reports the `mount_path`, a `type` of `"file"`, and the timestamps `created_at` and `updated_at`. The beta Add Session Resource endpoint (`POST /v1/sessions/{session_id}/resources`) names this return type `BetaManagedAgentsFileResource`.